**If the Claude Code sandbox is turned on but can't start, I'd like a hard failure. Is there a switch for that?**

There is: `sandbox.failIfUnavailable`, a setting that Claude Code 2.1.83 added on March 25, 2026. It covers the case where the sandbox is enabled but cannot start. With the setting on, Claude Code exits with an error in that situation instead of running unsandboxed.

Both conditions matter. The setting concerns a sandbox that you have already enabled and that then fails to come up, so use it together with an enabled sandbox when you prefer a stopped session to an unsandboxed one.